**Q: Beginner question. Once we've used up this minute's priority tokens on the Claude API, do the extra calls get rejected until the counter resets?**

Running out of committed capacity doesn't by itself cause a rejection. Priority Tier, the legacy prioritized service tier for organizations with an existing commitment, covers a set number of input and output tokens per minute. Requests beyond that amount drop to standard tier automatically, and you don't have to change or resend anything. Standard tier serves them with best-effort availability.

To see it happen, read `usage.service_tier` in each Messages API response, which names the tier assigned.

Regular rate limits are a separate matter. A request assigned Priority Tier draws on both your Priority Tier capacity and those limits, and it's declined if serving it would exceed the rate limits. Commitments are no longer sold.